**`--advisor` and `CLAUDE_CODE_DISABLE_ADVISOR_TOOL` in Claude Code**

`--advisor` and `CLAUDE_CODE_DISABLE_ADVISOR_TOOL` are the two per-session overrides of `advisorModel`, the Claude Code setting that picks which model answers the server-side advisor tool. The `--advisor` flag takes precedence over the saved key for one session. The `CLAUDE_CODE_DISABLE_ADVISOR_TOOL` environment variable turns the advisor off, and no value of `advisorModel` can turn it back on. The advisor is deprecated and turns off starting in January 2027.